The floor schematic in the `daily-production-report` skill (Claude for Manufacturing plugin) has three density modes, selected by the count of confirmed machines drawn. Full applies up to 24 machines and shows name, OEE (overall equipment effectiveness), availability and a state word such as `OK` or `DOWN`. Compact applies from 25 to 60 and shows name, OEE and state word, leaving availability to the OEE table below. By area applies above 60. The caption names the chosen mode. The cutoffs are starting values, to be tuned against real plants.